**Some senders keep landing in the wrong category, and there are a couple I'd like to block outright. Is that something Claude can sort out via Spark?**

Yes. The Spark plugin lets Claude reclassify smart categories and manage contacts. For a contact, Claude can block or accept it, set its category, mark it as important or primary, and toggle auto-summary. Contact management is part of write access, alongside drafting and triage, so it works only on accounts where you have enabled write access. The access level for each account is set in Spark Desktop > Settings > AI Agents.